No follow-up API call is needed to learn what work cost when a budget cap paused it in Claude Managed Agents, provided the client is reading the right stream. The session stream delivers that final cost as part of the pause, in the `session.usage` event. A client that polls can find the event in the session's events list instead. The one place to avoid waiting for it is a child thread's own stream, which does not carry `session.usage`.